An insurance software company has negotiated discounted rates. One of its developers caps a claims-summarizing agent at $5, sees it stop, and then finds that the billed amount for the job is below $5. He suspects the limit fired early.

The limit behaved correctly. A session budget in Claude Managed Agents (beta, header `managed-agents-2026-04-01`) is enforced on list cost, the running total of the session's consumption priced at public list rates. The organization's contracted price plays no part in that comparison. A session under a discount reaches its cap at the moment the list-price total does, so the billed spend might come out lower than the cap.

When choosing `max_list_cost`, he should think in list-price terms. An amount of `"500"`, which is $5 written in cents, allows $5 of work at list prices, whatever his company pays for it.